Over a day, a person may first receive a brief on the email and calendar items that most need attention, possibly with replies already drafted. Later come progress reports, including follow-ups on quiet threads, and alerts about things spotted in connected apps, which are checked every few hours between tasks. An approval request may arrive before a purchase or an outgoing email. These four message types all come from Claude Duet, the proactive agent in research preview, and land in the main thread, as well as on the phone when notifications are on.